**The agent's network traffic in Claude Desktop on 3P**

The agent is the Claude Code engine that Claude Desktop on 3P runs for every session in the Claude and Code tabs. It sends the inference requests. It also makes its own remote MCP connections, for example to a server that a marketplace plugin or a user-added plugin bundles. In Code sessions it does two more things over the network: it makes its own web fetches and its own plugin installs.